Support for a new protocol revision in one language says nothing certain about support in another. If the TypeScript library for the Model Context Protocol (MCP) handles a revision, the Kotlin library may or may not handle it yet, because the official MCP SDKs each set their own schedule for adopting revisions. The place to confirm the supported revisions is that SDK's own documentation.